To hand Claude Code ordinary text on stdin from a script, leave `--input-format stream-json` out of the command. That flag is meant for programs that emit one newline-terminated JSON line per message, so it doesn't fit a plain prompt. A pipeline such as `echo "your question" | claude -p` is enough, because plain text on stdin is the default input for `claude -p`.